**Logging Claude Code spend to a billing group through a Claude apps gateway**

Usage that passes through a Claude apps gateway cannot be broken down by claude.ai Project in usage reports. Spend can be logged under a billing group instead, on two conditions: the administrator has set `admin.billing_group_tag`, and v2.1.327 or newer runs on the gateway as well as on the user's machine. The user picks one of the identity provider (IdP) groups they belong to and enters it as the value of the Claude Code setting `attributionProject`.